**Q: New to the browser use tool. A link Claude clicked popped open another tab. How do I tell it?**

For `browser_toolset_20260801`, return a short acknowledgment together with a `browser_state` block. List all open tabs, put `"active": true` on the one your executor left active, and name the new tab in a `tab_opened` state change:

```json
{
  "type": "tool_result",
  "tool_use_id": "toolu_01EgTXj1FjE2FCTt2zNFWLao",
  "toolset_name": "browser",
  "content": [
    { "type": "text", "text": "Clicked element ref_5." },
    {
      "type": "browser_state",
      "tabs": [
        {
          "tab_id": "tab-1",
          "title": "Documentation",
          "url": "https://example.com/docs",
          "active": true
        },
        { "tab_id": "tab-2", "title": "Pricing", "url": "https://example.com/pricing" }
      ],
      "state_changes": [{ "type": "tab_opened", "tab_id": "tab-2" }]
    }
  ]
}
```

The API follows your text with a `Tab Context` footer listing both tabs. Leave the report out, and Claude could only find the unrequested tab by calling `list_tabs`.